**Q: We keep a blocklist of apps that Claude shouldn't touch with computer use. How do edits to it look in the Compliance API, and what do 0 and null mean?**

That is the organization's denied apps list: while it is in use, it names the apps on members' computers that Claude cannot ask to use. Edits appear in `GET /v1/compliance/activities` as `claude_computer_use_denied_apps_changed` (`ClaudeComputerUseDeniedAppsChanged`), with numbers of app IDs as values. The `current_value` is always set, and 0 means the list was cleared. A `previous_value` of 0 means the organization had no list, while null means the stored list could not be read. This entry shows a list added where none existed:

```json
{
  "type": "claude_computer_use_denied_apps_changed",
  "current_value": 4,
  "previous_value": 0
}
```